# Briefing: before the Managed Agents MCP server goes public

**Subject.** The TypeScript MCP server in anthropics/claude-quickstarts (`managed-agents/mcp-server-typescript`), which lets Claude start and chat with Claude Managed Agents as tools.

**Why a public URL is needed.** The stdio transport serves only Claude Desktop and Claude Code, since claude.ai in a browser can't spawn a local process. Supporting claude.ai means the HTTP transport, where a bearer token becomes the gate.

**What stands behind the gate.** Every agent and session in the workspace is visible to the server's Anthropic credentials. Unless the `ALLOWED_AGENT_IDS` allowlist is set, a token holder can enumerate agents with `list_agents`, read full system prompts and tool configs with `get_agent`, and run any agent on your bill with `create_session`. A learned or guessed `session_id` is enough to read, message, interrupt or archive that session.

**What the server already does.**

- It compares the token in constant time, keeps it out of logs, and returns a bare 401 for a wrong one.
- It matches each ID against `agent_…` / `sesn_…` / `sevt_…` before calling the API, with or without an allowlist, so no unchecked model-supplied string ends up as a URL path segment.
- `src/server-http.ts` returns 421 for a `Host` header that is neither a loopback name (the default) nor in `ALLOWED_HOSTS`, and 403 for an `Origin` header not in `ALLOWED_ORIGINS`. The `Origin` check affects only browsers, because server-to-server MCP clients send none. Both checks together block DNS rebinding, in which a web page points its own hostname at `127.0.0.1` to reach a local port on a laptop.

**What the operator does.**

- Deploy only with TLS, and rotate the token like any API key.
- For production, supply an API key from a dedicated workspace holding only the agents to be served. The workspace boundary then does the scoping, and the allowlist is the second line.